An architecture firm's IT lead, Samira, is setting up an agent and has three goals. It should reach the firm's project database, follow the firm's own drawing-review procedure, and recall on Thursday what it learned on Monday.

The Claude Platform has one extension for each goal. The Model Context Protocol (MCP), the open standard for AI integrations, connects Claude to tools and data, which covers the database. Skills teach Claude expertise, procedures and best practices, and they come pre-built or customizable, so the review procedure belongs in a customized skill. Memory stores let agents remember across sessions, and the memory files are kept on the customer's infrastructure, which here means the firm's own. Anthropic groups all three as ways to "Extend and customize what Claude can do": MCP for connections, Skills for know-how, and memory stores for recall between sessions.